**Can I let the agent look through a reference folder in my self-hosted Claude Managed Agents sandbox but stop it from changing files there?**

Partly. The SDK's `AgentToolContext` has two lists for this. The file tools (`read`, `write`, `edit`, `glob`, `grep`) are confined to the working directory plus whatever you put in `allowed_roots`. On top of that, `write` and `edit` refuse any path under `read_only_roots`. So make the folder reachable and list it as read-only. The other SDK spellings are `allowedRoots` / `AllowedRoots` and `readOnlyRoots` / `ReadOnlyRoots`.

The catch is `bash`. These lists are a guardrail for the file tools only and place no constraint on shell commands, so they do not stop a `bash` call from modifying that folder.